**After a successful MCP tunnel install I ran `kubectl get jobs` to look at the setup Job, and it isn't there. Did setup get skipped?**

Its absence is expected. When you install Anthropic's Helm chart for MCP tunnels on Claude Platform (research preview) with programmatic access, the setup component runs as a Helm pre-install hook Job. That component authenticates through Workload Identity Federation, fetches the tunnel token, generates a CA and registers it with Anthropic. Because it is a pre-install hook, `helm install` blocks until the Job completes, and once the Job succeeds Helm deletes it automatically. A clean return from `helm install` therefore means setup finished, and the `mcp-tunnel` Secret holds what it produced. If the command instead fails with a hook error, look into setup component authentication failures.